**Why would an org-metadata key return names and email addresses?**

*I gave a Compliance Access Key only `read:compliance_org_data`, believing anything about individual members needed the user data scope. A colleague says otherwise.*

Your colleague is right. The scope also works through the Admin API, where it reads your organization's plugins and plugin marketplaces, including members' personal plugins and the files in them. It reads your organization's connectors and members' connector requests too, which is in beta.

Those reads identify members. They carry user IDs, and some of them include names and email addresses. User listings and group membership still require `read:compliance_user_data`, but a key limited to `read:compliance_org_data` does reach member-identifying data through these plugin and connector reads.